Tabletop campaigns run for weeks in a game-master companion app, and its developer has been deleting the oldest turns whenever a chat grows long. Players complain that early plot points vanish. The app calls Claude Opus 4.6 from Python on Amazon Bedrock's `bedrock-runtime` endpoint, where compaction on demand, a beta, summarizes a conversation. It is requested through InvokeModel with the `compact-2026-09-04` beta and the parameter `compaction={"type": "summarize"}`:

```python
from anthropic import AnthropicBedrock

client = AnthropicBedrock(aws_region="us-west-2")

response = client.beta.messages.create(
    model="global.anthropic.claude-opus-4-6-v1",
    max_tokens=16000,
    betas=["compact-2026-09-04"],
    messages=[
        {"role": "user", "content": "We enter the ruined tower."},
        {"role": "assistant", "content": "A locked iron door blocks the stairs."},
        {"role": "user", "content": "We search for a key."},
    ],
    compaction={"type": "summarize"},
)
print(f"Stop reason: {response.stop_reason}")
```

The Anthropic SDK writes the beta name into the request body. Because this model doesn't support API version `2026-10-21` on Bedrock, the install command is `pip install -U "anthropic[bedrock]<2"`.